**My sync job saw a new Claude Desktop version, tried to grab the offline installer, and got a 404. I assumed the "latest" link would just hand me the previous build. Is it broken?**

It's working as designed, and it doesn't fall back. When the offline installer for the version a download URL serves isn't available yet, the download fails with HTTP 404 instead of returning an older installer. That can happen just after a new version appears in the redirect's `Location` header.

Keep the Claude Desktop on third-party (3P) offline installer you last downloaded, and retry later. On Linux (Ubuntu, beta), some versions might have no offline installer at all, and the download then works again with the next version.